A 200k-token response is longer than the 128K max output that Claude Fable 5 has on the synchronous Messages API, and Claude Fable 5 is not named among the models with a larger batch limit. The named ones are five Opus models (5.5, 5, 4.8, 4.7 and 4.6), three Sonnet models (5.5, 5 and 4.6) and Claude Haiku 5.5. They reach up to 300k output tokens on the Message Batches API, through a beta header:

```
output-300k-2026-03-24
```